`title` and `resources` are arguments of `client.beta.sessions.create`, the Python SDK call that opens a Claude Managed Agents session. `title` gives the session a name, and `resources` lists what gets mounted into it, such as a GitHub repository. They accompany `agent` (a reference with `type`, `id` and `version`), `environment_id` and `async_tools`. The agent must already exist before this call is made.

```python
import os

session = client.beta.sessions.create(
    agent={"type": "agent", "id": agent.id, "version": agent.version},
    environment_id=environment.id,
    async_tools={"type": "enabled"},
    title="Code review session",
    resources=[
        {
            "type": "github_repository",
            "url": "https://github.com/owner/repo",
            "mount_path": "/workspace/repo",
            "authorization_token": os.environ["GITHUB_TOKEN"],
            "checkout": {"type": "branch", "name": "main"},
        }
    ],
)
```